`bootstrapHeadersHelper` and `trustBootstrapDelivery` both carry the "MDM only" label in Claude Desktop. The label means each key can be set only in an MDM (device management) profile or in the local configuration file. When either key appears in the JSON response from a bootstrap server, the HTTPS endpoint an organization hosts to deliver per-user configuration, Claude Desktop ignores it. `bootstrapHeadersHelper` names an executable that prints bootstrap request headers, and `trustBootstrapDelivery` controls the consent prompt for settings the server delivers.